**How design-space-explore handles a parameter that isn't driving**

The design-space-explore skill in Anthropic's Claude for Manufacturing plugin tells Claude to stop before generating anything for a requested parameter that does not drive geometry, and to say precisely which parameter it is and why. In the skill's sample message, `hole_spacing` won't move the mounting holes because the sketch also carries a fixed 22mm dimension not tied to it. The message offers `wall_thickness` and `rib_count` as parameters that are driving, then asks: "Do you want to fix the sketch constraint first, or proceed on the two that work?"